Staff at an energy consultancy complain that Claude feels slower since a colleague deployed a conversation archiver. The archiver never blocks anything, but it uploads each transcript to storage first and replies only when the upload finishes.

That archiver is an always-allow server for Inference hooks, a feature for Claude Enterprise organizations only, in which Anthropic posts governed requests to the organization's server and waits for a verdict. Enforcement adds the server's round trip to the latency of every governed request, so the storage write is time that users spend waiting. It also uses up the verdict timeout, which is 5,000ms by default.

The remedy is to swap the order. The server should send `{"action": "allow"}` first and persist the frame, meaning the request body, afterward. The verdict doesn't depend on the write, and answering before persisting keeps the round trip out of the user's critical path.